**Welcome note for a new engineer on the Claude integration**

You'll inherit our refusal handler next week, so here is the background.

Our requests enable Resumable Messages, and with it another model can sometimes take over a turn that Claude refused. The feature is in beta and needs the header `resumption-2026-10-08`. As a beta feature, it is provided under the customer's agreement with Anthropic, such as the Commercial Terms of Service, and the Beta Services section of the Service Specific Terms.

It is offered in beta on the Claude API, Claude Platform on AWS, Microsoft Foundry, Claude Models on Google Cloud (both Anthropic managed and Google managed) and Amazon Bedrock. Bedrock has two limits: AWS GovCloud is excluded, and on bedrock-runtime only InvokeModel works, not Converse.

Fourteen models support it:

- Opus: `claude-opus-4-8`, `claude-opus-5`, `claude-opus-5-5`, `claude-opus-5-6`
- Sonnet: `claude-sonnet-5`, `claude-sonnet-5-5`, `claude-sonnet-5-6`
- Haiku: `claude-haiku-5-5`
- Fable: `claude-fable-5`, `claude-fable-5-1`, `claude-fable-5-2`
- Mythos: `claude-mythos-5`, `claude-mythos-5-1`, `claude-mythos-5-2`

If you've handled refusals before, expect some differences. Resumable Messages has its own rules for `refusal` stops and for requests that use server-side fallback, and they take priority over the general refusal and fallback rules in any conflict.

Start reading our handler at its first branch, on `stop_details.resumption.type`. With `available_on_other_model`, a `token` is supplied and we can hand the turn to another model. With `unavailable`, no other model can take it over. Ahead of that branch sits one unconditional rule: tool calls from a refused response are never executed.